**Newbie question about Claude Managed Agents: the server said my `add_ticket_note` custom tool is allowed, but no note appeared. Doesn't "allow" mean it ran?**

It means the call is cleared to run, not that it has run. A custom tool is one that your own application executes, and Claude Managed Agents (beta) only reports the permission outcome in the call's `evaluated_permission` field. When that value is `allow`, two jobs remain on your side: run the tool, then send the custom tool result back to the session.

Don't send a `user.tool_confirmation` for such a call. The API rejects a confirmation with a 400 error when the event's `evaluated_permission` is not `ask`. One exception to running it: skip the call if it closed before you got to it, such as after an interrupt.